Passed, Failed, Not attested and Descriptive are the four results that claude.ai Security posture can give a security control. Through the Compliance API they arrive as the identifiers `passed`, `failed`, `not_attested` and `descriptive`, in the `rating` field of the results endpoint, next to the control's `id` and `display_name`. Expect occasional differences from what the page or the Activity Feed shows, because the endpoint leaves out certain controls and certain attestations (statements that people record about a control).